The `web_fetch` tool, which fetches content from a URL, and the `web_search` tool, which searches the web, belong to `agent_toolset_20260401`, the prebuilt toolset of Claude Managed Agents. Both execute on Anthropic's servers, and the session's environment type does not change that. The file and bash tools in the same toolset behave differently: Anthropic runs them on the session's container in a `cloud` environment, and your own worker supplies and runs them in a `self_hosted` environment.